**Q: Google Cloud side is done. What goes in the Claude Security workflow file?**

Add `id-token: write` to `permissions`, and create two variables: `GCP_WORKLOAD_IDENTITY_PROVIDER`, the provider's full resource name, and `GCP_SERVICE_ACCOUNT`, the account's email address. A `google-github-actions/auth@v2` step signs in with them. Its `if` condition skips pull requests from external branches, meaning branches in another repository, such as a fork. The Claude Security Plugin's sample for Google Cloud's Agent Platform reads:

```yaml
      - uses: google-github-actions/auth@v2
        if: github.event.pull_request.head.repo.full_name == github.repository || !github.event.pull_request
        with:
          workload_identity_provider: ${{ vars.GCP_WORKLOAD_IDENTITY_PROVIDER }}
          service_account: ${{ vars.GCP_SERVICE_ACCOUNT }}

      - id: claude-security
        uses: anthropics/claude-plugins-official/plugins/claude-security
        with:
          use_vertex: "true"
          vertex_project_id: your-project-id
          vertex_region: global
          default_sonnet_model: claude-sonnet-5
          default_opus_model: claude-opus-4-8
```